The `errors` argument of Python's `open` addresses a pitfall in implementing `str_replace`, the text-replacement command of the Claude API's text editor tool (`str_replace_based_edit_tool`). An error raised on invalid Unicode during the write would leave the file empty. With the value `"replace"`, `?` is written for the invalid Unicode instead.

```python
# Write ? for invalid Unicode, since an error here would leave the file empty
with open(file_path, "w", encoding="utf-8", errors="replace") as f:
    f.write(new_content)
```